A veterinary clinic software company runs its appointment assistant on Claude Models on Google Cloud (Anthropic managed), the Claude API run by Anthropic and reached through a Google Cloud project. Everything landed in one place after setup, and the lead developer now wants an area for experiments and another for the live product.

Workspaces fit this need. Setup creates the company's Anthropic organization with a single one, called the Default Workspace. To add others, she opens the Claude Console from the Claude page in the Google Cloud console, which among the three predefined IAM roles requires `roles/claude.admin` on the project, and goes to **Settings > Workspaces**. That page also lets her rename or archive a workspace once an experiment ends. The Default Workspace is the exception: it can be neither renamed nor archived.